`putAdditionalBodyProperty()` and `putAdditionalProperty()` look alike but live on different builders in the Anthropic Java SDK for the Claude API. The first belongs to params classes such as `MessageCreateParams` and pairs with `_additionalBodyProperties()` for reading. The second belongs to nested classes such as `Metadata` and pairs with `_additionalProperties()`. Each accepts a name plus a `JsonValue`, and each should be given trusted input data only.

```java
MessageCreateParams params = MessageCreateParams.builder()
    .maxTokens(1024L)
    .addUserMessage("Hello, Claude")
    .model(Model.CLAUDE_OPUS_5_6)
    .putAdditionalBodyProperty("secretProperty", JsonValue.from("42"))
    .metadata(
        Metadata.builder()
            .putAdditionalProperty("secretProperty", JsonValue.from("42"))
            .build()
    )
    .build();
```